**A queue worker that rebuilds its setup every time**

For each podcast ad it mixes, a queue worker defines a brand-new workspace configuration, because its author worries that two ads would otherwise land in the same container and overwrite each other's audio.

With Claude Managed Agents (beta, header `managed-agents-2026-04-01`), that repetition is unnecessary. An environment is the sandbox configuration where the agent runs; it is created once, and multiple sessions can share it by referencing its ID. Isolation comes from the session: every session gets its own sandbox, a fresh Linux container, even when the environment is the same.

The Python worker can keep one `environment` and one `agent`, both created earlier, and start a session per ad:

```python
session = client.beta.sessions.create(
    agent=agent.id,
    environment_id=environment.id,
)
```